Every time a worker in self-hosted Claude Managed Agents receives a piece of work, a token comes with it. Nobody outside the deployment minted that token: the server created it. Self-generated credentials are one of three kinds that the server will accept. The remaining two are credentials issued by your identity provider and credentials that you set or created yourself. No fourth kind exists among the credentials that the server accepts.